Merging Claude's last reply and the person's next question into a single `user` message carries any thinking block along to the wrong place. The Claude API doesn't accept that arrangement and responds with status 400. Split the message again so that the block sits in the assistant message it came from. The error text to recognize is "messages.{i}.content: thinking blocks may only be in `assistant` messages".